A URL-cleaning utility at a garden center chain lowercases everything it touches. Since it was added to the staff scheduling app, calls that pass Slack channel IDs to manage Claude in Slack have come back with `400`.

Lowercasing breaks the format that the Claude Tag API enforces for Slack's own IDs, both in query parameters and under `slack` in a request body. An ID is rejected with `400` if it starts with the wrong letter, has anything besides capital letters and digits after its first letter, or exceeds 32 characters. Channels start with `C` or `G`. Workspaces start with `T`, or `E` for an Enterprise Grid.

The utility should skip these values, and a TypeScript guard can flag damage early:

```typescript
const isSlackChannelId = (s: string) =>
  s.length <= 32 && /^[CG][A-Z0-9]*$/.test(s);
```

The API is a beta for Claude Enterprise organizations only.